**Q: Round 2 of my eval hill-climb creates a skill file that didn't exist before. What am I supposed to diff it against?**

Use `/dev/null`. A brand-new artifact has no prior version, so the empty file stands in as the "before" side.

The rest is the same as any round of hill-climbing a Claude-powered app against a fixed eval: make the edit in the actual files in your codebase, then save the diff as `vN/change.patch`, where `vN/` is the round's directory (here `v2/change.patch`). That patch does two jobs. It is the round's record of what changed, and it lets you revert the change cleanly if you decide not to keep it.